**Q: My dashboard page is misbehaving. Should I just have Claude Code dump the whole browser console so it can figure it out?**

Claude Code connected to Chrome through the Claude in Chrome extension can read console messages, but asking for everything isn't the best approach, because logs can be verbose. Tell Claude what patterns to look for instead. A request such as this one narrows the search to errors at load time:

```text
Open the dashboard page and check the console for any errors when
the page loads.
```

Claude reads the console messages and can filter them for specific patterns or error types, which helps diagnose the problem.